A `web_fetch` call in Claude Managed Agents is checked against the environment's host list when networking is `limited`, the deny-by-default policy. The host of the requested URL has to match an entry in `allowed_hosts`. If nothing matches, the page is not delivered and the agent gets an error result as the outcome of the call. With the block below, fetching a URL on `api.example.com` passes this check, while fetching one on `news.example.com` produces the error result.

```json
{
  "networking": {
    "type": "limited",
    "allowed_hosts": ["api.example.com"]
  }
}
```